**Security scanners have buried me in bogus alerts before. Does the Semgrep plugin for Claude Code say anything about noise, or about what drives its findings?**

It addresses both briefly. According to the Semgrep plugin's listing in the claude.com marketplace, its analysis capabilities are "all powered by Semgrep's extensive rule library with minimal false positives." A false positive is an alert about something that is not really a problem. The statement applies to the capabilities Claude reaches through Semgrep's MCP server, including static application security testing (SAST), software composition analysis (SCA) and secrets detection. Keep in mind whose claim it is: "extensive" and "minimal false positives" are the listing's own words about the product.